**Q: My Claude API key was created for a single workspace. Can I point it at a different workspace with a header, and do I need that header at all?**

You can't redirect it, and you don't need the header. A Developer API key scoped to one workspace works only in that workspace, so its requests may omit `anthropic-workspace-id`, the header that names the workspace for a request. Sending the header is allowed on one condition: its value has to be the ID of the key's own workspace. Naming another workspace puts the request outside the key's reach, and the Claude API responds with a 404 `not_found_error`.